**zoom/scribe-quickstart is a demo**

The zoom/scribe-quickstart repository, Zoom's official sample for Zoom Scribe, is an app demo. The Scribe samples validation in the Zoom plugin, a partner-built Claude plugin in anthropics/knowledge-work-plugins, warns that it is not a complete production reference in three areas: job retry policy, durable queues and transcript storage.